The resource-to-content helper is the client-side MCP helper that turns a Model Context Protocol (MCP) resource into a Claude API content block, ready to include in a message. Seven Anthropic SDKs spell it their own way:

| Language | Call |
| --- | --- |
| Python | `mcp_resource_to_content(resource)` |
| TypeScript | `mcpResourceToContent(resource)` |
| C# | `BetaMcp.ResourceToContent(resource)` |
| Go | `mcp.ResourceToBlock(resource)` |
| Java | `BetaMcp.mcpResourceContents(resource)` |
| PHP | `BetaMcp::resourceToContent($resource)` |
| Ruby | `Anthropic::Mcp.resource_to_contents(resource)` |

Use it when your code manages the MCP client connection.